When Claude Code is installed through a company's internal npm registry and `claude` then reports `Error: claude native binary not installed.` on macOS or Linux, the registry's contents are worth checking. The native binary comes from a separate package per platform, so carrying `@anthropic-ai/claude-code` alone is not enough. Make sure the mirror includes every one of the eight platform packages named `@anthropic-ai/claude-code-*` alongside that meta package.